**`forceLoginMethod` and `forceLoginOrgUUID` versus gateway credentials**

`forceLoginMethod` and `forceLoginOrgUUID` are Claude Code managed settings that cannot coexist with `ANTHROPIC_API_KEY`, `ANTHROPIC_AUTH_TOKEN`, or `apiKeyHelper`, the three ways of supplying an LLM gateway credential. When either setting is present alongside one of those credentials, Claude Code shows `This machine's managed settings require a first-party login`. The wording changes to `Administrator policy requires a Cloud gateway sign-in` when the managed settings set `forceLoginMethod` to `"gateway"` or also set `forceLoginGatewayUrl`.